**Claude apps gateway: identity data and `forward_user_identity`**

Claude apps gateway never sends identity data (email, groups, sub) to Anthropic. The data travels from your identity provider (IdP) through the gateway to the Claude Code CLI, and the CLI stamps it on OTLP telemetry exports. Turning on `forward_user_identity` adds one more path: the gateway then also sends the developer's email and IdP subject as headers to your proxy.